Devon runs a four-person research group and has heard that other teams get notes and tickets generated from their call transcripts. He hasn't tried anything like it and wants a small first step before changing how the group works.

The starting point for Claude Tag is to add @Claude to a channel and see what it can read there. Devon can do this in the project channel where his call recorder posts transcripts. To build the meeting notes workflow afterward, he connects the tracker to that channel and gives Claude the job as a standing responsibility, an instruction sent once that covers later transcripts. The Introduction to Claude Tag course teaches more, and the Claude Tag docs cover documents, tickets and hosted pages made from a thread.